A central IT engineer looks after a parent organization with several linked subsidiaries. He was planning to collect a separate key from each subsidiary to see which connectors its members are asking for in claude.ai.

One key can be enough. List Connector Requests (`GET /v1/organizations/connector_requests`), in the beta Connectors API for Claude Enterprise organizations only, has an `organization_id` query parameter. A `read:compliance_org_data` or `read:org_audit` key created for all of a parent's linked organizations can pass it to read a child organization instead of the one the key was created in. The value is the child's UUID or its `org_`-prefixed ID. The `read:compliance_org_data` scope is accepted only while the Compliance API is enabled.

```bash
curl "https://api.anthropic.com/v1/organizations/connector_requests?organization_id=$CHILD_ORG_ID" \
    -H 'anthropic-version: 2026-10-21' \
    -H 'anthropic-beta: ce-connectors-2026-09-16' \
    -H "Authorization: Bearer $ANTHROPIC_API_KEY"
```

Any other key may pass only its own organization's ID, and a key with no organization of its own must always pass `organization_id`.